`message_id`, `subject`, `body_text`, `from_address` and `received_at` are the fields that the TypeScript action templates of the email-agent demo (`anthropics/claude-agent-sdk-demos`) read on email objects returned by `context.emailAPI.searchWithGmailQuery`. Action templates define one-click chat operations, and their handlers use these snake_case fields to identify an email and to get its subject line, body, sender and arrival time.

```typescript
const emails = await context.emailAPI.searchWithGmailQuery(query);
for (const email of emails) {
  await context.starEmail(email.message_id);
}
```